**The Authorization header in the Zoom REST API**

The Authorization header carries the credential for every Zoom REST API request. Its value is the word `Bearer` followed by the access token:

```
Authorization: Bearer {access_token}
```

The partner-built Zoom plugin's API Architecture guide states that all API requests require this Bearer token. For a full implementation of authentication, it refers readers to the plugin's Authentication Flows document or the zoom-oauth skill.